**Reading every page of project activity**

Project activity from `GET /v1/organizations/analytics/projects`, the beta Get Project Usage endpoint of the Claude API, arrives 100 results per page by default, and `limit` accepts 1 to 1000. A Claude Enterprise organization with more rows than that, calling with a `read:analytics` key, continues by sending an opaque cursor in the `page` query parameter. The loop ends once the cursor comes back null, which means nothing remains. Grouped and ungrouped responses both deliver that cursor in the top-level `next_page` field.